Chats created in claude.ai after your first import can still reach Claude Desktop on 3P (Claude Desktop on a third-party provider): a second run on the cutoff date, your last day of claude.ai access, collects them without duplicating anything. Imported projects also need attention. Their instructions wait for your review and acceptance, their files must be added back, and a folder has to be re-added to its project before Chat can use it. Saved memory and instructions get pasted in, and connectors get reconnected. Together these form the "after the import" part of the user checklist.